**Designing our layout on Claude Models on Google Cloud (Anthropic managed). Staging and production Skills should have different maintainers. One workspace each, or something else?**

Use one Google Cloud project each. On this platform every Agent Skill (a reusable package of instructions and resources for Claude) does belong to exactly one workspace, which makes workspaces look like a permission boundary. They aren't one. An IAM role applies to all workspaces in the Google Cloud project, so splitting staging and production into two workspaces inside a single project does not separate who can read, use, or manage the Skills. A role held by your staging maintainers would cover the production workspace as well. Putting staging and production in separate projects is what gives each group separate access.